The `detection_timeout` status message marks a Python cell that overran its time during programmatic tool calling, the Claude API feature in which code inside the code execution sandbox calls the request's other tools. Every such cell gets 90 seconds of wall-clock time. An overrun still produces a normal code execution result. The signs of the timeout are inside that result: `return_code` is non-zero, and the output carries `detection_timeout`.